**Using a different model for one piece of project work**

Suppose one task in a Claude Code project (public beta on Pro, Max, Ultra, Team, and Enterprise plans) should use another model than the one set for new threads in the project's **Threads** setting. If you're still sending the task, include the request in your wording, such as "Do this task with a smaller model". If Claude has already started the thread, the session that carries out the task, and it is running, open that thread and use its model picker.